**Self-test: installing Anthropic SDKs for Claude in Microsoft Foundry**

Anthropic's client SDKs reach Claude in Microsoft Foundry through either a platform-specific package or a platform-specific client class. Answer each question before reading on.

**1. A Python developer looks for a separate Foundry package. What should be installed?**
The main package, with `pip install -U "anthropic"`. Authenticating with Microsoft Entra ID, Microsoft's identity service, also takes `pip install azure-identity`.

**2. A Maven build lists only `anthropic-java`. What is missing?**
The Foundry artifact, which sits alongside `com.anthropic:anthropic-java`. Anthropic's examples put both at 3.27.0.

```xml
<dependency>
    <groupId>com.anthropic</groupId>
    <artifactId>anthropic-java-foundry</artifactId>
    <version>3.27.0</version>
</dependency>
```

For Entra ID, the Java build also gets `com.azure:azure-identity` at its latest Maven Central version.

**3. Which command adds Foundry support to a C# project?**
`dotnet add package Anthropic.Foundry`.

**4. What are the two Go commands for a service that uses Entra ID?**
`go get github.com/anthropics/anthropic-sdk-go/v2/foundry` fetches the Foundry package. `go get github.com/Azure/azure-sdk-for-go/sdk/azidentity` fetches the Azure Identity library.

**5. The PHP install names two packages. Which ones?**
The Anthropic SDK and Guzzle: `composer require "anthropic-ai/sdk" "guzzlehttp/guzzle:^7"`.

**6. After `bundle add anthropic`, how does a Ruby client authenticate with Entra ID?**
It is passed a token provider. The provider in Anthropic's Ruby example obtains its tokens from the Azure CLI, so the Azure CLI has to be installed to use that provider.